Thinking stays at the model's default when a request carries no thinking setting, and its tokens are counted as output tokens. Anthropic's answer-format measurement, which ran a 20-issue triage job on Claude Sonnet 5 under three final-answer instructions, sent no such setting. About half of the responses still included thinking. The output token figures from that measurement therefore cover thinking tokens as well as the final answers.